Who received a share, when it was given and which Plugin it concerns are the three things each record reports when a Claude Enterprise organization lists shares with `GET /v1/organizations/plugins/{plugin_id}/shares` in the Claude Plugins API. They appear in `target`, `granted_at` (date-time format) and `plugin_id`, alongside a `type` field fixed at `plugin_share`. The records arrive in an array called `data`, next to a `next_page` token for fetching more. Such a record is called a PluginShare object.